The MCP Registry Moderation Policy covers one registry: the official Model Context Protocol (MCP) Registry at `registry.modelcontextprotocol.io`, which is in preview. It does not govern subregistries, the downstream registries such as the GitHub MCP Registry. Each subregistry may have a moderation policy of its own, so a question about content on a specific subregistry should be sent directly to that subregistry.